**Total beginner question: my company has no Anthropic organization at all. Can we still get into the Verification Portal to link a cloud account?**

Yes. Create a free account in the portal at https://portal.anthropic.com and select **Company or organization**. Companies that already have an organization usually just sign in at that address. The route differs for anyone who signs in to the Claude Console through AWS or Google Cloud. Those users go to the Console's Grants or Programs page at https://platform.claude.com/settings/grants and click **Open Verification Portal** there. However you arrive, confirm which organization you're in before linking, since you can't move the linked account to another organization yourself.